A refuted raised goal in the math-proof plugin's siege skill is a more ambitious target, adopted after an earlier goal was proved, that then turns out false. It is not the run's verdict, and its refutation needs no verify queries, the worker checks applied to goals a run may conclude on. The judge sub-agent records it in the claims ledger, naming the refuting file, in this form:

```
REFUTED: [GOAL] …
```

Below that line the judge re-states the goal it proved earlier, and it concludes on that goal.